A medical writer reviewing a forecast wants to trace where the answers behind one trial's fact card were saved. He knows that the Clinical Trial Forecast skill, run in Claude Science, writes a fact card for each key trial from a 24-item checklist, but the trial's folder holds several kinds of file.

The files appear in two stages. First, each checklist worker group's answer goes into one file, where <NCT> stands for the trial's NCT id:

```
analyses/<NCT>/groups.json
```

The card step's brief, the instructions given to the helper agent for that step, covers this file. Then the skill's tools write the other files:

```
analyses/<NCT>/items/*.json
groups/*.md
```

For the answers as the worker groups gave them, the writer opens groups.json. The items/*.json and groups/*.md files were written afterwards by the tools.